An airline's baggage-rules bot, built on Claude, has test cases in two groups. Repeated runs of the carry-on group give nearly the same score each time, while the sports-equipment group jumps around with no code change. The developer can afford to iterate on only one.

When there is a choice of eval or slice, the `/claude-api hillclimb` workflow picks the one with the most signal per token. One component is low run-to-run variance at small rep counts, where a rep is one repetition of the eval. If the baseline's per-rep scores swing widely, a win is indistinguishable from variance.

That points to the calmer carry-on slice. If sports equipment is what matters, the remedy is to raise reps rather than chase noise. The other components of signal are a mechanism that actually drives the score and one that can be inspected.